A client service associate expects that when a family's name draws a blank in one platform, the obvious move is to try the firm's other platform. The portfolio-rebalance-review skill in Anthropic's Claude for Financial Advisors plugin rules that out under its Ask-Once, Then Route Convention, which applies when more than one connected tool could supply holdings and performance.

Whatever the first household search returns, whether a match, several candidates, nothing, or an unreadable error, Claude's next move is to ask the advisor which system is the book of record, before any other call to either platform. Candidates go into that same question. So does an unresolved name, as in the skill's example: "I couldn't find a Lindqvist household in Addepar — is Orion their book of record, or do they go by another name?" The reason given is that which platform holds the household is the advisor's to say.